**`managed-agents-2026-04-01` and self-hosted memory stores**

The beta header `managed-agents-2026-04-01` is required for memory stores in self-hosted sandboxes. In this feature, your own worker, rather than Anthropic's infrastructure, downloads each memory store into the sandbox and syncs the agent's changes back. It is offered through Claude Managed Agents on the Claude API. Its status is beta on every model, so the header applies whichever supported model the agent uses.